A general counsel keeps a folder of past reviews of AI systems, all laid out the same way, and the board is used to that layout. He worries that a review drafted with Claude's help will arrive in some unfamiliar format.

The `aia-generation` skill in the ai-governance-legal plugin of Anthropic's anthropics/claude-for-legal repository addresses this directly. On first run, the plugin's cold-start interview reads the team's seed documents, including a reference impact assessment, and the structure learned from that seed assessment is stored in `~/.claude/plugins/config/claude-for-legal/ai-governance-legal/CLAUDE.md`. When the seed structure is there, the skill tells Claude to use it. The stated point is that "this assessment looks like the other assessments this team produces." If no seed structure was captured, the skill writes the assessment in a default structure instead.